**`error.details.error_code` on `/v1/messages`**

`error.details.error_code` holds the specific code of a linked billing refusal on the Claude API's `/v1/messages` endpoint. Linked billing, in the Claude Platform OAuth beta, bills requests to a customer's linked organization. The request ID travels in the `request-id` header, and the body looks like this:

```json
{
  "type": "error",
  "error": {
    "type": "billing_error",
    "message": "...",
    "details": {
      "error_code": "linked_organization_spend_limit_reached"
    }
  }
}
```

The linked billing `401` and `503` errors carry no error code. Match those two on the HTTP status and `error.type`.